**Does the automatic session import in Claude Desktop on 3P move my old sessions, and will it run again at every launch?**

It neither moves them nor repeats. In Claude Desktop on third-party (3P), the automatic import of sessions from an earlier third-party configuration makes copies, so the originals remain in their old location. It runs a single time per computer, working in the background shortly after the app starts. The copied sessions then show up in the sidebar.

If you already brought some of those sessions in under the new configuration, the automatic import skips them, so they aren't added a second time. The import only happens where it is turned on, which your administrator controls.